The legacy example command of example-plugin, stored as `commands/example-command.md` in anthropics/claude-plugins-official, gives Claude three instructions to follow when a user invokes the slash command in Claude Code. They cover handling the input, doing the work with the allowed tools, and reporting back:

```
1. Parse the arguments provided by the user
2. Perform the requested action using allowed tools
3. Report results back to the user
```